`model`, `thinking` and `output_config` are examples of fixed fields on a Claude API message thread (beta). Fixed means two things: the field appears on each request of the thread, and it carries the value from the create request. This differs from `system` and `tools`, which you send once and the thread then keeps. A thread created with `model="claude-opus-5-6"` therefore names that model again on every continue request. With the SDK thread helper, this resending happens automatically on each turn.